How does an agent with an MCP server at `mcp.example.com` get through `limited` networking in a Claude Managed Agents (beta) cloud environment? One route names the host directly, as this Python SDK call does:

```python
environment = client.beta.environments.create(
    name="mcp-by-host",
    config={
        "type": "cloud",
        "networking": {
            "type": "limited",
            "allowed_hosts": ["mcp.example.com"],
        },
    },
)
```

The other route opens the MCP server endpoints configured on the agent without listing them: set `allow_mcp_servers` to `true`. That flag is `AllowMCPServers` in Go, `AllowMcpServers` in C#, `allowMCPServers` in PHP and `allowMcpServers` in Java.